On a developer's laptop, a tool that has Claude rewrite large legacy code files works every time. Deployed in the company's office network, the same Java program sometimes fails on the biggest files with no reply at all. It asks for a very long answer through a large `maxTokens` value, the cap on reply length, and waits for the result in one piece.

Some networks drop connections that sit idle for a while. When that happens, the request can fail or time out without any response from Anthropic. The Anthropic Java SDK pings the API periodically to keep the connection alive, which lessens the effect of such networks.

The better design for longer-running requests is streaming, where the reply arrives incrementally. Avoid pairing a large `maxTokens` with a non-streaming call.